Having heard that version 1.x of the `anthropic` Python SDK changed its networking library, the author of a used-textbook marketplace plans to rewrite every HTTP import in the project. One of those modules looks up ISBN data, another talks to a payment provider, and a third sets up the Claude client.

A blanket rewrite is more than the upgrade needs. The SDK's HTTP layer moved from `httpx` to `httpx2`, an API-compatible maintained fork, and the change matters where objects cross the SDK boundary.

```bash
rg -n -F -e "import httpx" -e "from httpx"
```

Each match marks a module that may hand `httpx` objects to the SDK, so it is a candidate to inspect. The client setup module is affected if it passes such objects. The ISBN and payment calls go to other services and are left unchanged, and `httpx` stays a declared dependency for them.